Before minting a time-limited token (a short-term API key) for another process to use with Claude Platform on AWS, review the IAM policy of the principal whose AWS credentials will create it. That principal needs everything a SigV4-signing principal needs, `sts:GetWebIdentityToken` and `sts:TagGetWebIdentityToken` included. It also needs the action granted to principals that are allowed to authenticate with an API key, and that action is `aws-external-anthropic:CallWithBearerToken`.